**Control came back, but the goal is still set**

You may find Claude Code waiting for your input even though the completion condition is unmet and hasn't been cleared. One cause is a run of several consecutive turns in which Claude answered the evaluating model but called no tool, which makes Claude Code stop the loop. You don't need to set the condition again. Send a prompt, and the checks resume after it, because the `/goal` you set is still in place.